While preparing a patch for Anthropic's claude-tag-plugins repository, a hobbyist named Kofi remembers two things. He knows of a trademark tied to part of his change, and one function was actually written by a friend. What does he have to say about each?

Section 5 of the project's Individual Contributor License Agreement (CLA) v2.2, "Original Creation", covers both. Kofi represents that each of his Contributions is his original creation. The friend's function is not, and Section 5 points to section 7 for submissions on behalf of others.

He also represents that his submissions include complete details of any third-party license or other restriction associated with any part of his Contributions, including related patents and trademarks. This duty extends to restrictions of which he is personally aware. Since he knows of the trademark, his submission needs to include its complete details.